**A silent callback handler during OAuth testing**

When the browser never comes back to an app and no error shows up at its callback, a likely cause in Claude Platform OAuth (beta) is an address mismatch. `auth.claude.com` sends errors only to a registered address and won't redirect anywhere else. The comparison is exact, so a shared prefix doesn't count and wildcards aren't supported. Only a local-development entry with an asterisk port, like `http://localhost:*/callback`, is flexible, and it covers any port. The parameter to compare against the app's registrations is `redirect_uri`.